**What changes with the template and what stays fixed in Pitch Agent decks**

The pitch-deck skill of the Pitch Agent plugin, published in Anthropic's `anthropics/financial-services` repository on GitHub, includes a formatting standards reference for PowerPoint pitch decks. It separates choices that the template decides from principles that hold under every template.

| Decided by the template | Constant regardless of template |
|---|---|
| Colors: the template's brand colors, rather than prescribed ones | Text must be readable against its background |
| Fonts: the template's font family | Tables must be actual table objects |
| Spacing: the template's existing conventions | Content should fill available space appropriately |
| Layout: the template's section structure | Formatting should be consistent across parallel elements |
| | Charts and images should be properly sized |

Several of the constant principles are backed by more detailed rules. On sizing and filling space, a table should span the whole width of its designated section, a chart should occupy a substantial portion of the area set aside for it, and an image should suit its context and never be thumbnail-sized.

On consistency, text boxes at the same hierarchy level should use identical font sizes. The content of a "Segments Included" box matches that of "Segments Excluded", and "Definition" content matches "Scope Rationale" content. Bullets in the left column match bullets in the right column, all label boxes match each other, and so do all section headers. One exception is allowed: sub-bullets or secondary text may be smaller than primary bullets, but only if that treatment is consistent across all boxes.